# Code review: two MCP tool definitions

These definitions come from a Model Context Protocol (MCP) server that uses the Streamable HTTP transport. The review applies specification version 2026-07-28.

```json
[
  { "name": "get_status", "inputSchema": null },
  {
    "name": "deploy",
    "inputSchema": {
      "type": "object",
      "properties": {
        "region": { "type": "string", "x-mcp-header": "Region" },
        "api_key": { "type": "string", "x-mcp-header": "Key" }
      }
    }
  }
]
```

**Blocking: `inputSchema` is `null`.** The field MUST hold a valid JSON Schema object even when the tool takes no arguments. Please use the recommended form, which accepts only an empty object:

```json
{
  "name": "get_status",
  "inputSchema": { "type": "object", "additionalProperties": false }
}
```

Plain `{ "type": "object" }` would be valid as well, but it lets through any object, properties included.

**Please change: `api_key` is mirrored into a header.** `x-mcp-header` copies a parameter into an HTTP header so that load balancers, proxies and WAFs can route and process requests without parsing the body. Those intermediaries can read the value, so passwords, API keys, tokens and PII SHOULD NOT carry the annotation. Remove it from `api_key`.

**Correct: `region`.** The annotation sits inside the schema of the property it mirrors, and its value names the `Mcp-Param-{name}` header. An argument of `"region": "us-west1"` leads the client to send `Mcp-Param-Region: us-west1`.

**No change needed: `$schema` is absent.** Both `inputSchema` and `outputSchema` default to JSON Schema 2020-12 in that case.

**Suggestion: optional fields.** Each tool has its `name`, the unique identifier, but nothing for people to read. A definition may also include `title` for a display name, `description` for what the tool does, `icons` for user interfaces, `outputSchema` for the output structure and `annotations` for behavior. A `description` on `deploy` would help.